**Q: Is there a standard loop for watching a Claude Managed Agents session live? I'd like to see what the agent says and which tools it uses, then stop cleanly.**

The canonical Python pattern iterates over the stream and matches on `ev.type`. It sits inside `with client.beta.sessions.events.stream(session.id) as stream:` (beta namespace), after the task has been sent within that block:

```python
for ev in stream:
    match ev.type:
        case "agent.message":
            for b in ev.content:
                if b.type == "text":
                    print(b.text, end="")
        case "agent.tool_use":
            print(f"\n[{ev.name}]")
        case "session.status_idle" if ev.stop_reason and ev.stop_reason.type == "end_turn":
            break
        case "session.status_terminated":
            break
```

Text blocks come from `agent.message` events and tool names from `agent.tool_use`. The idle case checks for `end_turn` because sessions also go idle when a custom tool call needs a response. The Claude Cookbook packages this loop as `stream_until_end_turn(client, session.id)` in its `utilities.py`.